An online school's grading assistant reconnects after an outage and gathers a long list of tool calls from the session's history. Many were handled before the outage, and the developer needs rules for telling finished calls from waiting ones.

For a Claude Managed Agents session with async tools (beta, header `managed-agents-2026-04-01`), three of the filtering rules apply here. Drop each call that has a result on the thread that made it. Drop each built-in or MCP call that has a confirmation on the thread that made it. Drop each call made by a `terminated` thread, because such a thread accepts no further input. The first two checks look at the thread that made the call, which matters when a subagent did the grading. The confirmation rule names only built-in and MCP calls, so an allowed custom tool call stays on the list until it has a result.